**Q: I have a Zoom access token now. How do I confirm it works against the API, and how do I watch my WebSocket service reconnect?**

The WebSockets preflight runbook in the Zoom plugin for Claude (partner-built, in anthropics/knowledge-work-plugins) gives a command for each. The first is a basic API probe that sends the token as a bearer credential:

```bash
curl -X GET "https://api.zoom.us/v2/users/me" \
  -H "Authorization: Bearer $ZOOM_ACCESS_TOKEN"
```

The second tails the service's app logs while you force reconnect tests:

```bash
pm2 logs your-websocket-service --lines 120
```

Replace `your-websocket-service` with your own service name. The runbook expects the token request and the API probe to return JSON, and the WebSocket service logs to show a connect -> receive -> reconnect sequence.